Expect a Model Context Protocol (MCP) library in your dependency list when you adopt Anthropic's client-side MCP helpers, the SDK functions that convert between MCP types and Claude API types. A Ruby project gets it with `bundle add anthropic mcp`, which brings in the official `mcp` gem. A PHP project runs `composer require "anthropic-ai/sdk" "guzzlehttp/guzzle:^7" "mcp/sdk"`, where `mcp/sdk` is the official MCP PHP SDK. Go's helpers rest on the MCP Go SDK. In C#, the MCP client itself comes from an official package named `ModelContextProtocol`.